Before a Monday meeting, the operations manager of a catering business wants to tell her staff what they would get by adding their shared workspace to Claude. She needs a plain list of the parts.

The ActVox plugin for Claude, which reads and updates a shared ActVox workspace, comes with four skills, each meant for one kind of request. They are `actvox` for reading or updating the workspace, `actvox-document` for saving documents as pages, `actvox-html-page` for interactive HTML blocks, and `actvox-team-setup` for setting up or reorganizing a workspace. It also has three slash commands, whose names begin with a slash: `/actvox-inbox`, `/actvox-setup` and `/actvox-status`. The last piece is `actvox-worker`, which works a single assignment or @mention that the user has named. An ActVox connector to `api.actvox.com` is included as well.